After an action in Claude Desktop's iOS Simulator, a call can ask to read the screen so that Claude receives the accessibility tree, a listing of on-screen elements and text. Claude Code's telemetry leaves the tree out but, on some of these calls, reports whether it arrived. `"failed"`, `"stopped"` or `"two_screens"` indicate no tree; `"agreed"`, `"changing"`, `"spinner"` or `"unchanged"` indicate that Claude received one. The status is stored in `sdk_host.screen_read` on the OpenTelemetry event `claude_code.host.mobile_simulator.action`, sent by Claude Code v2.1.213 or later.